**Q: Scripting `openshell-prover check`. Exit 1 is the only failure I need to catch, yes?**

No, exit 3 matters too. `openshell-prover`, installed with NVIDIA OpenShell, checks whether a policy allows anything that a second policy, the boundary, does not:

```sh
openshell-prover check sandbox.yaml --boundary boundary.yaml
```

A policy that stays inside its boundary produces `result: within_boundary` and exit 0. One that goes beyond it produces `result: exceeds_boundary` and exit 1, along with a counterexample: a request that the policy allows and the boundary does not, such as `host=example.com:443` with `method=GET path=/`. When the prover cannot decide, it exits 3. For that reason the README of the OpenShell demo in anthropics/claude-quickstarts says to treat anything but 0 as drift.